**How to look for flights and hotels with eDreams in Claude**

These steps follow the description that eDreams gives in its Claude marketplace listing, where it appears as a plugin for finding flights and hotels.

1. **Open the listing.** The eDreams page is at claude.com/marketplace/plugins/edreams, and it has an "Add to Claude" link that opens in a new tab.

2. **Decide what you need to find.** The plugin provides exactly two tools, meaning named functions that come with it. One is `search_flights` and the other is `search_hotels`, so the trip components it names are air travel and hotel stays.

3. **Say where and when.** The listing's instruction is "Just tell it where and when you want to travel." A destination and dates, given in ordinary conversation, are the starting point. For example, a traveler might write that they want to go to Lisbon during the second week of May and need both a flight and a hotel.

4. **Review what comes back.** According to the listing, eDreams responds quickly with the cheapest and best options so that you can decide faster.

5. **Compare in the same place.** The listing presents eDreams as an alternative to checking dozens of browser tabs. It says that searching and comparing both happen in one place, for flights and for hotels, through a simple conversation.

For the Lisbon traveler, the two parts of the request correspond by name to the plugin's two tools: the flight to `search_flights` and the hotel to `search_hotels`.